**Handover memo: the service that answers requests for more usage**

You are taking over the job that resolves spend limit increase requests, which members of our Claude Enterprise organization file from claude.ai when they want a higher cap. It runs on the Spend Limits API through the Python SDK's `client.beta.organization.spend_limits` methods. Four things deserve your attention before you edit it.

First, the credential. The job uses an Enterprise Admin API key carrying two scopes. Listing or retrieving increase requests, and retrieving a spend limit, need `read:spend_limits`. Approving, denying, setting an override and deleting an override need `write:spend_limits`. If the primary owner issues a replacement key, ask for both.

Second, please keep the approval path on `POST /v1/organizations/spend_limit_increase_requests/{id}/approve`. It is tempting to reuse `POST /v1/organizations/spend_limits`, since the two calls write the same per-user limit row. The direct write leaves the request pending, however, and only the approve endpoint moves it to `approved`.

Third, the job sends members its own message about each decision. Anthropic emails the member by default on both approval and denial, so our calls turn that email off:

```python
import anthropic

client = anthropic.Anthropic()
requests = client.beta.organization.spend_limits.increase_requests
requests.deny("slir_01AbCdEfGhIjKlMnOpQrSt", suppress_notification=True)
```

`.approve(...)` accepts the same `suppress_notification=True` argument. Should you ever retire our messaging, drop the argument so that members hear from Anthropic again.

Fourth, leave the retry logic for denials as it is. Repeating `POST /v1/organizations/spend_limit_increase_requests/{id}/deny` on a request that is already `denied` returns HTTP 200 with the existing resource, which the job counts as success. When the request is already `approved`, the endpoint rejects the call. That rejection marks a conflicting decision, so the job flags it for a person instead of trying again.